Twelve networks appear on the supported list of one social media plugin for Claude. Substack, Google Business Profile, Mastodon, Bluesky and Threads are on it, along with Pinterest, YouTube, TikTok and X, and so are LinkedIn, Facebook and Instagram. Someone checking whether Claude can help with posts on any of these will find the list on the Claude Marketplace page for Buffer, which is the party making the compatibility claim.